**Which field decides whether my streamed draft gets kept or thrown away?**

*I collect text from a Claude API stream with fallback enabled and write it to a database at the end.*

Check the final stop reason. Server-side fallback (beta, header `server-side-fallback-2026-07-01`) retries a refused request on another model within the same call, but the request can still end in a refusal. A stop reason of `refusal` means that no model answered, so drop whatever text you collected. In the Python SDK, the value arrives on the `message_delta` event:

```python
for event in stream:
    if event.type == "message_delta":
        if event.delta.stop_reason == "refusal":
            collected_text = ""  # no model answered
```

A `fallback` block partway through the stream is no reason to discard anything, because the second model continues from the earlier text.